# How to Work Through Claude for Government Organization Setup in More Than One Sitting

These instructions are for an organization owner in Claude for Government who wants to begin the organization setup wizard, stop partway, and pick it up again later.

**Open the wizard.** Go to the organization admin portal. If setup is unfinished, you will see a banner that says **A few steps remain before your team can use Claude**. Click **Resume setup** in the banner.

**Look over your seat tiers.** When you reach the **Seat tiers** step, read the list it shows. Every tier that is available to your organization appears there.

**Stop when you need to.** Each step offers **Continue later**, which takes you out of the wizard. You do not have to reach a particular step before you use it.

**Come back.** Return to the organization admin portal whenever you are ready, and reopen the wizard through the same banner.

**Use the portal pages if that suits you better.** A change made in the wizard is the same change that the matching page of the admin portal makes. The wizard is a guided route through those settings, so where a wizard setting has a matching portal page, either place produces the same result.

**Review the checklist at the end.** The last step, **Finish**, displays the full readiness checklist for your organization. If a check on the list is unclear, the documentation for the Readiness page explains what each one means.